A traveller deciding when to set out and which border crossing to use may want to know how long the wait is at the moment and how waits run in a typical week. In the Claude marketplace on claude.com, the plugin whose listing says it supplies this information is Borders. Its description names airport waits alongside border waits, and it includes both departure timing and the choice of crossing.